**Claude Opus 5 wrote a tool call as ordinary text in its answer. I figured the tool still gets executed and the stray text is only cosmetic. Right?**

It does not get executed. A tool call that lands in the text output never runs, so whatever action it described has not happened. Claude Opus 5 can produce this on the Claude API when thinking is turned off with `thinking: {"type": "disabled"}`.

There is a second cost: the written-out call stays in the conversation history, so it is still there on later turns. To address the cause, use adaptive thinking at a lower effort level. That means leaving out `thinking` or sending `{"type": "adaptive"}`, and lowering `output_config.effort`.